**Q: If we manage Claude Code in the terminal through the Enterprise Admin Console, doesn't that mean our prompts get routed through Anthropic?**

No. While a terminal uses the connection you set in the Enterprise Admin Console, model requests and their content travel from the developer's terminal to your provider or gateway. If you set a base URL for the provider, they go to that address.

The terminal does talk to Anthropic, for the sign-in and for your settings: it downloads settings from `api.anthropic.com` and handles sign-in tokens through `platform.claude.com`. Claude Code's own telemetry is a separate flow. The sign-in sends some usage metrics, and the WebFetch domain check sends page host names to `api.anthropic.com` unless **Skip WebFetch domain check** is on.